Before a letter signed by a law student goes out, its sign-off must match the student practice rule of the jurisdiction, because that rule can require disclosure language. Most jurisdictions want the signer identified as a law student or certified legal intern and the supervising attorney identified too, and some prescribe specific forms. That is the account given in `client-letter`, a skill in Anthropic's legal-clinic plugin (anthropics/claude-for-legal), which warns that its own templates carry only a generic form needing adjustment.